Keiko, a wedding planner, asked Claude for a schedule viewer that pulls events from Google Calendar, then shared it with her assistant. The assistant opened it and was puzzled that it didn't simply run on Keiko's calendar connection.

This is how connected apps work in Claude artifacts, the tools and pages that Claude builds beside a conversation. Everyone connects their own apps, even when using a shared or published artifact. The assistant therefore needs to connect her own Google Calendar to Claude, and the viewer uses her connection.

Live sharing is the exception. A live-shared artifact shows results from the connection of the editor who shared it, so if Keiko shared it that way, the results would come from Keiko's connection. Connecting apps to an artifact is available on Pro, Max, Ultra, Team, and Enterprise plans, on Claude on web and desktop.